# Troubleshooting rejected Get Skill Usage requests

These entries cover `GET /v1/organizations/analytics/skills`, a beta analytics endpoint of the Claude API. First confirm the basics: a Claude Enterprise plan and an API key with the `read:analytics` scope.

**The date is reported as too recent.** Skill usage typically lags by one day, and the lag varies by query. The error names the latest available day; request that day or an earlier one.

**Last week's numbers have changed.** Figures may be revised by a few percent in the days after they first appear.

**`ending_date` is not accepted.** It is valid only together with `starting_date`, can be no more than 366 days after it, and can be at most today. If the last day of a range seems to be missing, recall that this UTC date is exclusive. Omitting it selects today, fixed when the first page is served and reused for later pages.

**A filter returns 400.** Check the dimension name. `filter[]` supports only `product`, `rbac_group_id`, `share_status`, `skill_name` and `user_id`.

**A grouping returns 400.** The list for `group_by[]` is shorter: `product`, `rbac_group_id` and `user_id`, with at most 100 entries. `share_status` and `skill_name` can filter but cannot group. A valid call such as `group_by[]=user_id` adds the dimension value to each row as an extra field and pages through `next_page` as usual.

**A sorted request returns 400.** Either `order_by` holds something other than `skill_name` (the default), `attributed_list_price`, `distinct_user_count`, `estimated_overage_spend` or `invocation_count`, or sorting was combined with a breakdown:

```http
GET /v1/organizations/analytics/skills?date=2026-03-10&group_by[]=user_id&order_by=invocation_count
```

Sending `order_by`, or `order` alone, fails whenever the request has `group_by[]` or filters on `product`, `rbac_group_id` or `user_id`.